A newsroom retired its morning-briefing feature last week and revoked access for the service account that had set it up. Briefings still appear every day, and the platform engineer wants to know why the schedule survives an identity that can no longer call Claude.

The briefings come from a Managed Agents deployment, which runs an agent on a schedule, on Claude Models on Google Cloud (Anthropic managed). That platform is the Anthropic-operated Claude API reached through a Google Cloud project. Access was checked when the deployment was created, and a deployment doesn't re-check its creator's access on each scheduled run.

To stop a deployment on this platform, pause it or archive it. The engineer archives this one, since the feature is gone. A session that is already running is stopped separately: it takes a `user.interrupt` event sent by itself, and it can be archived or deleted once it is `idle`.